`executor.shutdown(wait=False, cancel_futures=True)` is the next-to-last step of `end_running_calls()`, the cleanup function in Anthropic's Python async tool loop tutorial for the Claude Messages API. Before it, the function collects finished results, builds a `failed` result for each ID in `running`, clears `running` and `packages`, and calls `stop.set()`. After it, `add_results(unsent)` stores the results if there are any. A `finally` clause makes the function run on every exit from `run_loop()`.

```python
def end_running_calls() -> None:
    unsent = take_finished(0)
    stopped_text = (
        "This tool call was stopped before it finished. Its outcome is unknown."
    )
    for tool_use_id in running:
        unsent.append(
            {
                "type": "tool_result",
                "tool_use_id": tool_use_id,
                "content": f"{packages[tool_use_id]}: {stopped_text}",
                "status": "failed",
            }
        )
    running.clear()
    packages.clear()
    stop.set()
    executor.shutdown(wait=False, cancel_futures=True)
    if unsent:
        add_results(unsent)


try:
    run_loop()
finally:
    end_running_calls()
```